**Questions and answers: finding documentation for Claude Mythos and Claude Fable models**

*I use Claude Mythos 5.2. Why do I keep landing on pages titled "Fable"?*
Claude Mythos 5.2 is documented together with Claude Fable 5.2. The page "What's New in Claude Fable 5.2" describes capabilities, API changes and availability for both models:
`https://platform.claude.com/docs/en/models/fable-5-2/whats-new-fable-5-2.md`

*Is Claude Mythos 5 paired the same way?*
Yes, with Claude Fable 5. Their shared page is "Introducing Claude Fable 5", which covers capabilities, API changes and availability stages:
`https://platform.claude.com/docs/en/about-claude/models/introducing-claude-fable-5.md`
Match the version number before reading, because the version 5 pair and the version 5.2 pair have separate pages.

*Where is prompting advice for Claude Mythos 5.2?*
"Prompting Claude Fable 5.2" applies to Claude Mythos 5.2 as well as Claude Fable 5.2:
`https://platform.claude.com/docs/en/build-with-claude/prompt-engineering/prompting-claude-fable-5-2.md`
It supplies prompt text and advice on effort, early stopping, approvals, code ownership, progress updates and subagents. Further topics are built-up caution, instructions and harnesses written for earlier models, and reports and refusals. The page also states the order in which to apply this advice.

*Is there one document that explains every migration between Claude models?*
Claude Platform publishes a separate migration guide for each target model, meaning the model that an application is moving to. The Migration Guide page lists those guides:
`https://platform.claude.com/docs/en/about-claude/models/migration-guide.md`
Reading it is the first of two steps: find the entry for the target model there, then fetch that guide.